A museum's membership coordinator needs two ways of organizing her mailing list. She wants to group people herself, such as donors and school teachers, and she wants subjects that people subscribe to, such as exhibitions or family events.

The Resend connector for Claude offers audience segments for the first need and subscription topics for the second. The listed actions differ slightly. For segments, the connector can create, list, get and remove them. For topics, it can create, list, get, update and remove them. Update appears in Resend's list for topics and does not appear in its list for segments. She asks her AI agent to create a donors segment and an exhibitions topic; the matching Resend tools are `create-segment` and `create-topic`.